**My MCP deprecation proposal points people to a newer feature. Does that one have to ship a full revision earlier?**

It doesn't. Under the Model Context Protocol (MCP) feature lifecycle policy, when the migration path in a deprecation Specification Enhancement Proposal (SEP) names a replacement feature, that replacement must be Active in the revision in which the deprecation takes effect. Active means part of the Current specification revision.

The replacement and the deprecation may land in the same revision, so an earlier release of the replacement is not required. What fails the rule is naming a replacement that would only become Active in some later revision. The condition applies only when a replacement is named, since a SEP may instead state explicitly that no migration path is required.